Requests like jotting down a note, setting a reminder, marking tenders, filing tenders into a folder, saving a filter or reversing an action all ask Claude to act in Masnet in the user's name. The Masnet plugin, listed in the Claude marketplace for Chilean public procurement, assigns these requests to the skill called masnet-acciones-y-propuestas.